The `email` argument of `client.organization.users.list` in the Python SDK looks up a member of a Claude Enterprise organization by address through the Admin API. Each result has `id`, `email` and `role` attributes, and the key needs the `read:members` scope.

```python
import anthropic

client = anthropic.Anthropic()

users = client.organization.users.list(email="departing@example.com")

for user in users:
    print(f"{user.id}: {user.email} ({user.role})")
```

The match tolerates variants of the same address. Check that the returned member is the intended person before passing the `id` to the beta sign-out endpoint.